For large data-room categories, such as one holding 300 contracts, `diligence-issue-extraction` tells Claude to work in batches. The skill, part of Anthropic's claude-for-legal corporate-legal plugin, asks for the running issues list to be updated after every batch and for any red (🔴) finding, meaning one that affects deal value or structure, to be flagged immediately instead of being held until the whole category is finished.